Configure a self-hosted Claude Managed Agents server to reject calls that have no workspace, and you lose the feature that checks agent sessions for risky acts. The same loss follows from setting the server up for several tenants, or from bringing your own authorization service. Any one of these three setups is enough to make risk detection unavailable.